Mantic, a forecasting listing in the Claude marketplace, names a group of tools for working with forecasts. The group includes these nine:

```
get_forecast
list_forecasts
inspect_forecast
get_forecast_structure
get_forecast_history
get_forecast_cdf
get_question_forecasts
compare_forecast_changes
explain_forecast_change
```

Mantic's listing says that it helps users inspect probabilistic forecasts and their reasoning, review historical forecasts, and examine cumulative probability distributions. The nine forecast tools above belong to the 24 tools that the listing names in total.